Amazon Bedrock offers threshold compaction, the feature that summarizes older context once input tokens reach a trigger, in beta and lists it for the Messages API only. The models are Claude Fable 5.1 and 5, Claude Mythos 5.1 and 5, Claude Opus 5.5, 5, 4.8 and 4.7, Claude Sonnet 5.5 and 5, and Claude Haiku 5.5. Amazon Bedrock (bedrock-runtime) has its own separate model list.